Running the API, storefront and portal of the ACME demo as separate processes requires installing the npm workspace beforehand, which `npm ci` in `examples/` does. The API process comes from this command:

```bash
uvicorn retail.api.main:app --app-dir examples --reload --port 8000
```

Each web app then starts with `npm run dev`, once in `examples/retail/storefront-web` (port 3000) and once in `examples/retail/merchant-web` (port 3100). These manual steps apply to the retail example of Anthropic's anthropics/commerce-agents repository.